`worktree` is the Claude Code settings key that configures how Claude Code creates git worktrees. Under it, `worktree.baseRef` decides whether new worktrees branch from the remote default branch or from your local HEAD. `worktree.sparsePaths` checks out only the directories you need in each worktree. `worktree.symlinkDirectories` symlinks large directories into each worktree instead of duplicating them. These keys have the scope Any file: user (`~/.claude/settings.json`), project (`.claude/settings.json`), local (`.claude/settings.local.json`) or managed settings from an organization.